# Worked example: a Zoom RTMS meeting summarizer on a free model

Suppose a developer builds a summarizer that receives live transcript text from Zoom through the `@zoom/rtms` package and sends it to a free model on OpenRouter. The AI integration guide in the Zoom plugin, a Claude plugin in the anthropics/knowledge-work-plugins repository, covers the configuration and two failures this developer may meet.

**Configuration.** The Zoom side takes two variables, and the model side takes one:

```bash
ZM_RTMS_CLIENT=your_client_id
ZM_RTMS_SECRET=your_client_secret
OPENROUTER_API_KEY=sk-or-...
```

`ZM_RTMS_CLIENT` carries the client ID, while `ZM_RTMS_SECRET` carries the client secret. The guide also lists `OPENAI_API_KEY`, `DEEPGRAM_API_KEY` and `ASSEMBLYAI_API_KEY` as AI service keys, for OpenAI, Deepgram and AssemblyAI respectively.

**First failure: a long meeting.** The summarizer collects the whole transcript and submits it in a single request, which fails. This matches the guide's warning that free models (Gemma, Qwen and DeepSeek via OpenRouter) have context limits, meaning caps on how much text fits in one request, and that long transcripts may fail as a result. Following its advice, the developer cuts the transcript into chunks and summarizes incrementally.

**Second failure: 429 errors.** With the transcript now split, the summarizer sends its chunks all at once and some requests come back with a 429 error. Rate limiting is another limitation the guide lists for the same free models. Its solution is to implement retry with backoff and to stagger requests. The developer therefore makes the summarizer wait before repeating a rejected request and spaces the chunk requests apart.